**Don't leave the loop while the session still needs an answer**

Breaking on every idle event is a mistake in Ruby code that streams a Claude Managed Agents (beta) session. A session can go idle because it is waiting for your response, for instance to a tool call held for approval. In that state the program should go on reading the stream and reply to each paused call where that call's event is handled. The guard tests the idle event's stop reason for `:requires_action`:

```ruby
case event.type
in :"session.status_idle"
  break unless event.stop_reason.type == :requires_action # waiting on you
else
  # other branches
end
```